An empty `audience` array on a `claude_artifact_sharing_updated` activity, as returned by the Compliance API's GET `/v1/compliance/activities`, says that the artifact itself is not shared with named users, with its organization or with anyone who has the link. It does not prove that nobody else can reach the artifact. People can still have access in other ways, such as through a folder that contains it or a folder above that one.